An outcome that remains active after the client tried to stop it points to a budget pause in Claude Managed Agents (beta). When a session has reached its budget (`budget_reached`), the stop request is not rejected, yet nothing comes of it: the rubric-graded goal is not marked `interrupted`. Acceptance alone therefore does not show that the outcome ended. The event handled this way, accepted and ignored, is `user.interrupt`.